The hand-written custom tool loop for Claude Managed Agents, in its basic TypeScript form (one `for await` over `client.beta.sessions.events.stream(session.id)` that answers each `agent.custom_tool_use` event), has three known gaps. It has no handling for dropped streams or restarts. A tool error or a failed send stops it. And when an interrupt closes a call before the tool has started, for instance while someone is still approving it, the tool runs anyway. The Managed Agents reference custom tool loop handles every one of these cases and requires `@anthropic-ai/sdk` 1.19.0 or later.